**Can each of my servers create its own Claude API user profile at startup?**

*We run a dozen instances of the same service. I figured each one could create the customer's profile when it boots, passing the same `reference_id`, and Anthropic would dedupe them.*

It won't dedupe them. `POST /v1/user_profiles` isn't idempotent, so each call produces another user profile even when `reference_id`, your own identifier for the end customer, matches an existing one. A user profile represents one end customer, and each customer should have one. Create it once, save the returned `id` (the `uprof_` value) on your customer record, and have every service instance look it up there.